Marco is a freelance consultant who has just taken over the ad account of a dental practice. He suspects the same images have run for too long and that part of the spend is going nowhere. He wants a review of the account before recommending anything.

The Facebook Ads by Markifact plugin in the Claude marketplace has a component named facebook-ads that matches this job. It is for working with Facebook Ads through Markifact, meaning Meta Ads Manager, with Instagram ads included. Its listed uses include Facebook Ads reports, account audits, creative fatigue and wasted spend reviews, audiences and lead forms. Marco's concern about stale images falls under creative fatigue reviews, and his concern about money falls under wasted spend reviews. An account audit covers his wider look at the practice's account, and lead forms are on the list if the practice uses them.